A marketing message can move from the audience's pain point or opportunity, to the positioning of the offering, to what separates it from alternatives, and last to the call to action. Phrased from the audience's side, those steps answer "Why should I care?", "What is the solution?", "Why you?" and "What should I do?", in that order. Anthropic's marketing plugin calls this sequence the message hierarchy and sets it out in its campaign-plan skill, which produces campaign briefs.